Lucía wrote a Claude Code mod that alerts her teammates when a deployment finishes. One of them hears a beep but never sees any words, and she wants her code to learn what went out.

Of the four mods API calls that show text without starting a turn, `$.ui.status`, `$.ui.toast`, `$.ui.log` and `$.ui.notify`, only `$.ui.notify` answers. It resolves to `{ isSent: true, channel }` when the user's channel wrote the notification to their terminal. `channel` is the value of the `preferredNotifChannel` setting that sent it, such as `kitty` or `terminal_bell`. The `terminal_bell` channel rings the bell and shows neither the text nor the title, which matches her teammate's beep.

```javascript
const sent = await $.ui.notify('Deployment finished')
if (sent.isSent && sent.channel === 'terminal_bell') $.ui.toast('Deployment finished')
```

A terminal doesn't report whether it showed the notification. `isSent: true` means that it was sent, not that the user saw it.